# From Thesis to Appendix: Pages 6-12 of the Earnings Update Report

Anthropic's financial-services repository on GitHub includes an earnings-reviewer agent plugin, and that plugin's earnings-analysis skill carries a template, `report-structure.md`, for a DOCX earnings update report. The later pages of the report move from what the quarter means for the investment case to what it means for value.

Pages 6-7 hold the Updated Investment Thesis. Most of the space, one to two pages, goes to the Thesis Impact Assessment. Each key thesis pillar, meaning one of the original statements on which the investment view rests, is restated in a bullet opened with the ■ character and given a status of STRENGTHENED, UNCHANGED or WEAKENED. An analysis of 150-200 words follows, built on specific evidence from the quarter that supported or challenged the pillar. A half-page Risks Update then gives a brief assessment of whether new risks have been identified and whether existing ones have been mitigated or have worsened.

Pages 8-10 are titled Valuation & Estimates and open with a one- to two-page Updated Valuation. Its discounted cash flow (DCF) update shows revenue growth and EBIT margin moving from old to new values, lists terminal growth and the weighted average cost of capital (WACC), both marked unchanged in the template, and states the new DCF fair value beside the prior one.

Pages 11-12 are an optional appendix. Detailed quarterly models, covering income statement detail plus cash flow and balance sheet highlights, go in if space allows. Call transcript highlights, such as key Q&A excerpts and notable management quotes, are optional. A peer comparison with market share implications belongs there if peers have reported.